**Should `connection from a non-loopback address` in the MCP tunnel proxy log worry me? We use Claude Enterprise and have one install on Helm and another on Docker Compose.**

The answer differs for your two installs.

On Helm, the warning means that something besides the pod's own tunnel client connected to the proxy. Confirm that `networkPolicy.ingress.enabled` is `true`, and confirm that your cluster's network plugin enforces NetworkPolicy.

On Docker Compose, you'll see the warning with every request. Look at `peer_addr` in the line: when it's the address of the `tunnel-client` container, the warning is expected.